An insurance-claims dashboard has to start agent sessions, and its developer also runs command-line tools against the same machine to manage things by hand. She wants to know whether each caller needs a different sort of secret. The agent service is self-hosted Claude Managed Agents, which means her company runs the server itself.

One type of credential covers these callers: the server API key, which authenticates requests to your server. Your applications hold it, so the dashboard uses it. The `ant` CLI holds it as well, and so does the admin CLI, `cma-server-admin`, which creates environments and their environment keys.

Workers are a separate case. The programs that poll the server and run the agent's shell and file tools hold an environment key, which authenticates one environment's work queue and that environment's sessions.